Setup steps for connecting Claude to Mitratech TeamConnect are found at docs.aries.ai/claude. The connection depends on an ARIES administrator setting up an MCP server, and it also needs TeamConnect to have the ARIES™ module. Both conditions are the stated requirements of Mitratech Legal, the plugin listed in the Claude marketplace for TeamConnect work.